The "thinking blocks were modified" error is a 400 `invalid_request_error` from the Claude API:

```text
messages.{i}.content.{j}: `thinking` or `redacted_thinking` blocks in the latest assistant message cannot be modified. These blocks must remain as they were in the original response.
```

It means a thinking block was edited, reordered, or dropped from a run of blocks. Despite the wording, the affected block can sit in any assistant turn. Resend every assistant turn exactly as it came, including its `redacted_thinking` blocks.